**Q: I'm new to this and a bit worried. If Claude watermarks its writing, will I see odd symbols in my drafts? And does it disappear once I paste the text into my own document?**

You won't see anything. When a Claude model that supports watermarking, such as Claude Opus 5.5 or Claude Sonnet 5.5, generates text, it weaves an imperceptible watermark directly into that text. The watermark doesn't alter the meaning, quality, or readability of the response.

Pasting doesn't remove it. Since the watermark is part of the text itself, it goes along when you copy the text and paste it somewhere else, and it may persist through some editing. Text that has been heavily edited, paraphrased, translated, or mixed into other writing may no longer carry a detectable mark.